**On-call runbook: an agent session is waiting for input**

Use this runbook when a Claude Managed Agents (beta) session stops to wait for a tool approval.

**1. Receive the alert.** The application's webhook subscription supplies the notification. Subscribing to webhooks is the way to be told that a session has paused for input.

**2. Confirm the cause.** Look for a `session.status_idle` event whose `stop_reason.type` is `requires_action`. A session emits it when it has run out of other work and at least one call is still waiting on you. A session with async tools might never emit it, so work from the call's tool-use event and its ID in that case.

**3. Sort the waiting calls.** Read `stop_reason.event_ids`. Some IDs may belong to custom tool calls that are waiting for a custom tool result from the application. Check `evaluated_permission` on each listed event and keep those marked `ask`, since only they take a confirmation.

**4. Answer from the terminal or from code.** For an interactive decision, run `ant beta:sessions connect`. It shows the call and, when you allow or deny it, sends the `user.tool_confirmation` event. For a scripted decision, use the Python SDK, passing the session ID first:

```python
client.beta.sessions.events.send(
    "sesn_011CZkZAtmR3yMPDzynEDxu7",
    events=[
        {
            "type": "user.tool_confirmation",
            "tool_use_id": "sevt_011CZkZbMpR8aS3Wtv5Yq2Ln",
            "result": "allow",
        },
    ],
)
```

This approval has no `deny_message`. To refuse the call, change `result` to `"deny"` and add a `deny_message` string that explains why.

**5. Check for leftovers.** The session continues only after every blocking call has been resolved, so return to the ID list if it has not moved.